Rosa is building a chart titled "prompts users clicked Yes on" for Claude in Word and PowerPoint. The attribute she chose does not measure that.

Her data is Claude for M365 telemetry on a custom OpenTelemetry collector, offered to Claude Enterprise organizations and direct-provider deployments on Amazon Bedrock, Google Cloud Vertex AI, Microsoft Foundry, or an LLM gateway. The add-in sets `tool.accept_decision` on an `agent.tool_execution` span when the tool starts. Its value, `manual`, `auto_accept`, or `deferred`, records whether the user's approval was required at that moment. It does not record whether an approval card was shown, before or during the run, or what the user answered.

The attribute is not set when `tool.caller` is `server_tool`, meaning the model provider runs the tool, or on a PowerPoint slide worker's call. Rosa can chart approval requirements at tool start instead.